In the secrets manager of a bicycle manufacturer sits a credential beginning with `sk-ant-admin01-`. A new hire plans to reuse it for a dashboard of staff engagement with Claude, reasoning that an administrative key should open every report for the company's Claude Enterprise organization.

That prefix marks a Console Admin API key, and a key of this type cannot call the Claude Enterprise Analytics API, the API that reports engagement, adoption, and cost data for Claude Enterprise organizations. The dashboard needs an Analytics API key. This is an Enterprise Admin API key, created in claude.ai rather than in the Claude Console, that carries the `read:analytics` scope. Only the organization's primary owner can create it, so the new hire should ask that person for one. The Console key remains the right credential for the Claude Code Analytics API.